Suppose a role policy on a Claude apps gateway sets only `banner.text` in its `desktop` block, and Claude Desktop no longer receives the shared `banner.backgroundColor`. That happens because the gateway swaps nested objects and arrays entirely rather than merging their parts. Other inheritance works per key: a role policy's value is used for most keys, and unset keys come from the base, the same way `cli` settings do. `disabledBuiltinTools` and `builtinToolPolicy` preserve base restrictions, and `managedMcpServers` has a separate merge rule under `policy_mode: layered`. The base is the `desktop` block of the `match: {}` catch-all policy.